**Naming the workspace when listing review notices on AWS**

Beyond AWS credentials and a SigV4 signature, the curl example for fetching Anthropic's compliance review notices on Claude Platform on AWS also states which workspace the request belongs to. The workspace ID is kept in the shell variable `$ANTHROPIC_AWS_WORKSPACE_ID` and is sent in a request header, not in the URL. For the beta List Review Notices endpoint (`GET /v1/compliance/review/notices`), that header is `anthropic-workspace-id`, written in curl as `-H "anthropic-workspace-id: $ANTHROPIC_AWS_WORKSPACE_ID"`.